Amazon Bedrock and Amazon Bedrock (bedrock-runtime) list thinking for the Messages API only, on all Claude models. Thinking is the feature that lets Claude reason before it answers. The third AWS offering, Claude Platform on AWS, goes further and lists it for Managed Agents as well as the Messages API, also with all models. So the three AWS routes agree on Messages API support and differ on Managed Agents, where thinking is always on.